**An AI diligence statement can signal how to read the work**

An AI diligence statement discloses AI's role in something you share, and it can also tell other people how to approach that work. You decide whether you stand behind a given piece made with AI. For example, you might write: "I asked Claude to summarize this article. Here's the summary; read it with discernment." Used this way, the statement gives you the flexibility to choose the level of review for each task you conduct with AI.